**Q: Claude read the number on my gauge photo right but picked the wrong unit. Is that a known thing, and how do I deal with it?**

The Claude Cookbook notebook "Best practices for using vision with Claude" (May 8, 2024), whose code calls `claude-opus-5-5`, records this kind of mistake. Shown a speedometer with "What speed am I going?" and no examples, Claude answered 140 kilometers/hour when the correct reading was 140 miles/hour.

The notebook's fix was adding examples to the prompt: two earlier speedometer images, each followed by an assistant reply stating the unit ("You are going 70 miles per hour." and "You are going 100 miles per hour."). Claude then answered 140 miles per hour. Examples with images don't always work, so test them on your photos.